**Q: `BetaManagedAgentsUrlMcpServerParams` only got a name and a URL in my Java code. Did I miss a step? Where does the token for the MCP server go in Claude Managed Agents?**

You didn't miss a field on the agent. In Managed Agents, the agent declares an MCP server with no auth at all. The credentials live in a vault, which is a separate store for MCP server credentials. When you start a session, attach the vault that has credentials for that server's URL by calling `.addVaultId(...)` on `SessionCreateParams`:

```java
var session = client.beta().sessions().create(SessionCreateParams.builder()
    .agent(agent.id())
    .environmentId(environment.id())
    .asyncTools(BetaManagedAgentsSessionAsyncToolsEnabledParams.builder().build())
    .addVaultId(vault.id())
    .build());
```

The agent says which server exists, and the session brings the vault. These calls sit under the Java SDK's `client.beta()` namespace.